**Measuring prompt cache use from Claude spans**

To see how much of a step's input touched the prompt cache, compare the integer token counts on a Claude API or Anthropic SDK OpenTelemetry span. Reads from the cache are in `gen_ai.usage.cache_read.input_tokens`, and writes are in `gen_ai.usage.cache_write.input_tokens`. Both are already counted in `gen_ai.usage.input_tokens`, so adding them to it counts those tokens twice. Output is in `gen_ai.usage.output_tokens`. Every figure describes only the step that the span represents, for example one request or one model request.